Usage credits let work in Claude continue past a plan's usage limits. When they are enabled and a person hits the session limit (which resets every five hours) or a weekly limit, the work continues on usage credits instead of stopping. They can be purchased on paid plans, including Pro, Max, Ultra, Team, and seat-based Enterprise plans.